**How many weeks does the oncall-kit shadow period last before Claude goes live?**

It isn't measured in weeks. According to the `oncall-setup` skill in Anthropic's oncall-kit, shadow exits on "evidence, not the calendar." During shadow, Claude's diagnoses post to a review channel or thread and are graded daily. Promotion to live follows the shadow-exit bar in `eval/replay.md`, which the skill treats as canonical. That file also covers quiet channels: too few alerts means extending shadow, not promoting. The skill recommends shadow for the alert-watch routine. The handoff is a read-only weekly report, so it goes live immediately.